Once `values.yaml` is ready and the rendered manifests are reviewed, a Claude Enterprise MCP tunnel stack can go onto a Kubernetes cluster with Helm 3.19 or later. Whatever release name you use has to contain `mcp-tunnel`, and the chart reference needs your verified version and digest. In bash or zsh, `helm install` does the deployment and `kubectl rollout status` lets you watch it:

```bash
helm install mcp-tunnel \
  oci://us-docker.pkg.dev/anthropic-public-registry/charts/tunnel:<chart-version>@<chart-digest> \
  -n mcp-tunnel \
  -f values.yaml &&
  kubectl -n mcp-tunnel rollout status deployment/mcp-tunnel
```